A marketing operations lead at a freight company has brand material scattered everywhere: a brand book, email templates, call recordings, a competitor analysis and an old style guide. She wonders whether an AI tool would treat them all as equally reliable.

Tribe AI's Brand Voice plugin for Claude Cowork, kept in the anthropics/knowledge-work-plugins GitHub repository, does not. The source-ranking reference of its discover-brand skill sorts every discovered brand source into one of five categories, each with a trust weight: AUTHORITATIVE 1.0 (the baseline), OPERATIONAL 0.8, CONVERSATIONAL 0.6, CONTEXTUAL 0.3 and STALE 0.1. The weight multiplies the score a document earns from the ranking factors:

```
ranked_score = final_score × category_trust_weight
```

Her brand book therefore keeps its full score, while a superseded style guide keeps a tenth of its score.